**Q: Looking over the Binder Gauntlet reference panel, it seems some of the "marketed" proteins come with safety or withdrawal notes. Am I reading that right?**

A: Yes. Four marketed entries in the Binder Gauntlet developability panel carry such notes. Aprotinin is marketed and was suspended for some years after a safety trial. Desirudin, which is hirudin variant 1, was marketed and later commercially discontinued. Ecallantide, an engineered Kunitz domain, is marketed with an anaphylaxis warning on its label. Brolucizumab, a single-chain Fv (antibody variable regions in one chain), is marketed with a post-marketing immunogenicity and retinal-vasculitis signal. These statuses come from public record, namely labels and company statements, and were not re-verified for the back-tests page in anthropics/life-sciences.